**Q: Checking my understanding of the Anthropic C# SDK: when a name has `Beta` in it, that follows the Claude API's own stable/beta split, yes?**

Yes. According to the CLAUDE.md guide in `anthropics/anthropic-sdk-csharp`, the `Beta` prefix mirrors the API split. The beta surface consists of the `client.Beta.*` services and the `Anthropic.Models.Beta.*` namespaces.

The convention reaches the public helpers as well: a public helper that works over beta-only types is named `Beta*`. `BetaMessageContentAggregator`, the beta counterpart of `MessageContentAggregator`, has a name in that pattern. If you contribute a public helper built on types that exist only in the beta surface, start its name with `Beta`.